Is early-stage or late-stage funding dominating? Are pre-money valuations compressing or expanding? Which sub-sectors drew the most rounds and the most capital, which investors were most active, and where are deals concentrated geographically? Where historical data exists, how does total capital deployed this period compare with a typical one? Answering these questions is the trend analysis that Claude performs ahead of slide design under Step 5 of the funding-digest skill, which ships in S&P Global's partner-built plugin in anthropics/financial-services.